**`client.beta().sessions().create(...)` line by line, with one repository**

`client.beta().sessions().create(...)` creates a Claude Managed Agents session (beta) from Java and can mount a GitHub repository in the same request.

```java
var session = client.beta().sessions().create(SessionCreateParams.builder()
    .agent(agent.id())
    .environmentId(environment.id())
    .asyncTools(BetaManagedAgentsSessionAsyncToolsEnabledParams.builder().build())
    .addVaultId(vault.id())
    .addResource(BetaManagedAgentsGitHubRepositoryResourceParams.builder()
        .url("https://github.com/org/repo")
        .mountPath("/workspace/repo")
        .authorizationToken("ghp_your_github_token")
        .build())
    .build());
```

`.agent(...)` takes the ID of an agent that must already exist. `.environmentId(...)` names the environment. `.asyncTools(...)` receives a `BetaManagedAgentsSessionAsyncToolsEnabledParams` built with no setters. `.addVaultId(...)` attaches the vault with the GitHub MCP credential, and `.addResource(...)` declares the repository.